A developer who wants to get rid of a Managed Agents agent or session thread will find nothing to delete it with, because the beta API gives these two resource types no delete call. Retiring one means archiving it. For an agent, the HTTP request is `POST /v1/agents/{agent_id}/archive`, which Python and TypeScript expose as `client.beta.agents.archive`. For a thread, those SDKs provide `client.beta.sessions.threads.archive`.